By default, the Anthropic Java SDK names each class-based tool by taking the simple name of the class and converting it to snake case: a class called `ParseJSON` yields the tool name `parse_json`. When a developer wants the tool to go by some other name while the class keeps its own, the annotation to put on the class is `@JsonTypeName`.

```java
@JsonTypeName("read_json")
static class ParseJSON {
    public String text;
}
```

The value `read_json` replaces the derived name exactly as typed.